**A permission prompt appears even though a Claude Code hook approved the call**

Some tool calls keep asking for permission in Claude Code after a settings-file or plugin hook approves them. Check whether Claude is reading from a network path or calling an MCP tool flagged `requiresUserInteraction`. The prompt also persists for a connector tool that the organization configured as `ask`, provided that setting reaches Claude Code in the session. A tool that an Agent SDK app labels `always_ask` prompts too, except when the permission mode itself approves the call. These four prompts are beyond the reach of a hook's `"allow"` decision.